**Rotated video in Zoom raw capture**

Raw video streams from the Zoom Windows Meeting SDK do not always arrive upright: they may be rotated by 0, 90, 180 or 270 degrees. Code that displays or processes a frame should check the angle first, leaving frames at 0 as they are and rotating all others. The angle is reported by the frame object, a `YUVRawDataI420`, through its `GetRotation()` method.

```cpp
int rotation = data->GetRotation();  // 0, 90, 180, or 270
```